Security posture events are never backfilled in the Activity Feed of Anthropic's Compliance API. Attestation changes made while the Compliance API was off stay without activities, and so do changes made before the feed began recording these activities for the organization. Apart from those periods, the feed can rarely miss a change of any kind. An empty stretch of the feed therefore does not show that nothing changed.